Can Claude watch `npm install && npm run build` scroll by as it happens? It cannot. Text printed by a running command stays with the application, and Claude finds out what was printed only once that text arrives inside a `tool_result` block, the block that carries a tool's output, in the following request. The absence of streaming is one of the limitations of the bash tool in the Claude API.